Ahead of releasing a macOS app built on Zoom's Video SDK, the SDK and API names it relies on should be checked against the documentation or the raw docs, since those names can change from one version to the next. That advice comes from the Video SDK macOS 5-Minute Preflight Runbook, a file in the Zoom plugin for Claude that Anthropic's knowledge-work-plugins repository hosts as a partner-built plugin.